Combined server and client tool calls, meaning one Messages API response that calls both kinds of tool, occur more often with Claude Opus 5.6 than with Claude Opus 5.5. They come with a rule for the next message: it may hold `tool_result` blocks and nothing else. Adding any other block to that reply makes the request return a 400 error, so review the tool loop when migrating.